**I've always ended my system prompts with an "AVAILABLE TOOLS" list so Claude knows what it can call. A coworker says it's redundant. Don't I need it?**

Your coworker is right. The tool schemas that you pass in the `tools` parameter of a Claude API request are already rendered into the request, so Claude sees them without any help from the system prompt. A prose list that repeats each tool's name and description only inflates the prefix, meaning the tokens sent ahead of the conversation, and it should be removed.

In the Claude Cookbook's cost optimization example of August 9, 2026, deleting such a recap from a claims agent with about a dozen tools took the prefix from 2,517 to 2,125 tokens, a saving of 392.